Setup instructions for a system missing from the Claude for Manufacturing plugin's four-row setup table are left to `custom-connector`, and only after the plant has made its choice. The onboarding step that reviews those systems is also barred from trying a connection, accepting a credential or recommending a third-party server. A search result that merely looks plausible is not grounds for calling a system connectable either. These prohibitions apply to Step 12, Connector options, of the plugin's `onboarding` skill.